Dozens of audiobook chapters are queued for pronunciation notes at once, and a narration studio's developer matches containers to chapters by assuming that jobs come out in the order they went in. She wants a link that doesn't depend on guessing.

That link already exists in Claude Managed Agents (beta) for self-hosted sandboxes. Every claimed work item, the unit that a worker takes from the environment's queue, carries its session ID. A spawn script or `--on-work` handler puts that ID in place of `{session_id}` in `GET /v1/sessions/{session_id}`. The retrieved session holds `metadata`, which contains whatever file references were passed when the session was created, such as a chapter's S3 path.

The lookup is required because the work item carries the ID but not the metadata. Once the path is known, the studio's script stages the chapter into the working directory before any tool runs, since Anthropic doesn't mount it.